`graph_client_id` is the value that carries an organization's own Entra app client ID into the Claude for Outlook manifest. The claude-for-msft-365-install plugin offers it for organizations whose policy forbids consenting to a third-party app. Such an organization registers a single-tenant Entra app with the same delegated Graph permissions (Mail.ReadWrite, Calendars.Read, People.Read, User.Read, offline_access), grants admin consent on that app, and passes its client ID as `graph_client_id` when generating the Outlook manifest. The data flow is the same, but approval lives under the organization's app instead of Anthropic's.